# The `IZoomVideoSDK` Interface

At the centre of the Zoom Video SDK for Linux is `IZoomVideoSDK`, the main C++ interface. The Linux API reference in the video-sdk skill of the partner-built Zoom plugin groups its methods by purpose, and four of those groups besides session management are covered here, along with utilities.

**Lifecycle.** `initialize(ZoomVideoSDKInitParams& params)` and `cleanup()` both report their outcome as `ZoomVideoSDKErrors`.

**Listeners.** Events reach an application through `IZoomVideoSDKDelegate`, the callback interface.

```cpp
virtual void addListener(IZoomVideoSDKDelegate* listener) = 0;
virtual void removeListener(IZoomVideoSDKDelegate* listener) = 0;
```

**Feature helpers.** A helper is an object that controls one feature, and the interface hands out fourteen of them. Media is served by `getAudioHelper()`, `getVideoHelper()` and `getShareHelper()`; users by `getUserHelper()`; messaging by `getChatHelper()` and `getCmdChannel()`. Recording and streaming use `getRecordingHelper()`, `getLiveStreamHelper()` and `getIncomingLiveStreamHelper()`. The rest are `getPhoneHelper()`, `getLiveTranscriptionHelper()`, `getCRCHelper()`, `getWhiteboardHelper()` and `getSubSessionHelper()`.

**Settings.** Five getters form this group: `getAudioSettingHelper()`, `getVideoSettingHelper()`, `getShareSettingHelper()`, `getNetworkConnectionHelper()` and `GetAudioDeviceTestHelper()`. The last is the only one written with a capital G, and it returns an `IZoomVideoSDKTestAudioDeviceHelper*`.

**Utilities.** Three methods deal with the version and with logs.

```cpp
virtual const zchar_t* getSDKVersion() = 0;
virtual const zchar_t* exportLog() = 0;
virtual ZoomVideoSDKErrors cleanAllExportedLogs() = 0;
```

One utility class stands outside the interface: `IVideoSDKVector`, the SDK's vector collection.